**Q: MCP server's webhook-signing key: it's at the OAuth `jwks_uri`, yes?**

No. The `jwks_uri` from RFC 8414 carries the authorization server's token-signing keys. In the MCP Events extension (SEP-3415, created 2026-10-05, Final), the keys for the optional `v1a,` webhook signature are published on the server's Server Card, on the remote entry for the MCP endpoint, in the `signingKeys` member of:

```
remotes[].extensionsInfo["io.modelcontextprotocol/events"].webhooks
```

The value is a JWK set of ed25519 keys with `kty: "OKP"` and `crv: "Ed25519"`. Keys carry a `kid`, and rotation publishes the new key alongside the old one. This location depends on ext-server-card#55, the pull request that adds the `extensionsInfo` map to Server Card remotes. Fetch the card only from the origin you connect to for MCP.